Kenji has a salary negotiation on Thursday and has been rehearsing lines at the bathroom mirror. The mirror never asks anything back, so he freezes whenever a real person says something he did not expect.

Voice mode in Claude, a spoken two-way conversation, is a good fit for practice. Kenji can ask Claude to play the other side, here his manager, and to throw follow-up questions he has not prepared for. The same approach works for a job interview or a hard conversation.

He is also learning Spanish for a trip. In voice mode he can hear how something is pronounced and then try it himself in a real back-and-forth. Voice mode works in many languages beyond English, with those languages in beta. Claude does not detect the language automatically, so he picks it in settings or prompts Claude to switch.